Two studios are co-developing a mobile puzzle game. An engineer at the first hands over a long Claude Code conversation so that the second can carry on, and the attempt to continue it ends in a 403 error. Trying a different Claude model doesn't help.

The model isn't the issue. In Claude Code and the Claude Agent SDK, continuing a conversation from another organization can cause a 403 error on any model. Continuing it takes a credential from the organization it came from, meaning a sign-in, Workload Identity Federation settings, or a Developer API key belonging to the first studio's organization. If the second studio can't access that organization, its option is to start a new conversation.

This differs from account-bound thinking blocks under preserved thinking, where the API drops blocks of earlier reasoning from another account and the drop doesn't fail the request.